**I never modify Claude's `thinking` blocks. I send them back byte for byte. Can dropping one tool from `tools` halfway through a conversation really invalidate them?**

It can. Under preserved thinking in the Claude Messages API, leaving the `thinking` block untouched is not enough. The block remains valid only while everything ahead of it is unchanged, and that covers three things: the `system` prompt, the `tools`, and the messages that come before the block. Removing a tool changes `tools`, so it is an edit to that earlier history, just as rewording `system` or trimming an old message would be. The guide "Change tools or instructions without failing the prefix check" gives patterns to use in place of such edits.